Counting characters in downloaded conversations is how a developer at a translation bureau currently estimates what each team spends on Cowork. The totals never look trustworthy, and a manager now also wants response times.

Compliance API session transcripts are the wrong input for this. Neither local transcripts (sessions on users' machines) nor remote transcripts (sessions in the cloud) include token usage, cost or latency. Their text is also incomplete as a measure of volume, since thinking blocks are left out and tool inputs and results are truncated to 10,000 bytes by default.

Token usage and cost are available through the Claude Enterprise Analytics API, so the spending report should draw from there. The manager's response-time figure cannot be read from the transcripts, which stay useful for prompts, replies and tool calls.